# Questions and answers on StockPilot's weekly-report skill

**Where is the skill, and what does it belong to?**
It is the file `agent-decomposition/.claude/skills/weekly-report/SKILL.md` in Anthropic's GitHub repository anthropics/cwc-workshops. It is part of StockPilot, the materials for Code with Claude 2026 Workshop W5, where an outdoor-gear retailer's inventory-management agent is decomposed with Skills, code execution and one subagent. The inventory data is simulated.

**Is it maintained?**
No. The workshop materials are labeled as not maintained and not accepting contributions.

**Does it handle only weekly reports?**
It recognizes four cadences by phrasing. "Run the check" or "the sweep" means Daily, "the report" or "weekly review" means Weekly (Monday), and "supplier review" means Monthly. Anything else is Ad hoc and is scoped to what was asked. If the request doesn't say which, Claude is told to infer the cadence from the wording.

**Where do stockouts come from, and how are they shown?**
Stockouts and low stock both come from the latest-date rows of `/mnt/user/data/stock_levels.csv` joined with `/mnt/user/data/products.csv`. The template's Stockouts table has this header:

```markdown
| SKU | Product | Warehouse | Days out |
```

**What about open purchase orders?**
They are read from `/mnt/user/sinks/purchase_orders.jsonl`. The Open POs table, where PO stands for purchase order, has five columns:

```markdown
| PO | SKU | Qty | Supplier | ETA |
```